Twice in one week, Marcus lost work in the terminal inside Claude Desktop's Code tab. He closed a tab without realizing that a database migration was still going. Later a shell died and its tab vanished, taking with it the error output that he needed.

Claude Desktop v1.49585.0 (2026-09-08) improved terminal tabs in Code for both situations, so Marcus should update to that version or later. After the change, tabs showed when a command was still running and asked before closing a tab in that state. A tab whose shell crashed or was killed stayed open with a Restart option instead of closing silently with its output. Marcus can read what the dead shell printed and then choose Restart.